**Q: I assumed compaction on the Claude API always means somebody sits through a pause while the summary gets written. Is that unavoidable?**

It can be avoided. Compaction condenses a long conversation's earlier turns into a summary that takes their place, and the pause you describe belongs to compaction triggered at a token threshold, where the request that crosses the threshold writes the summary before answering. With on-demand compaction, a separate request returns the summary. If you send that request in the background, which is called background compaction, no turn waits for the summary at all. For example, the Claude Cookbook's latency demo runs background compaction once the prompt passes 50K tokens, in a chat of ten insurance claims at about 8K tokens each.